**My manager wants evidence that our Claude Enterprise MCP tunnel really works before we announce it. Which log line should I show her?**

Show her a `request completed` line from the `mcp-proxy` log, captured from a test tool call. It counts as proof when `request_host` holds the connector's hostname and `status`, your MCP server's response, is `200` or `202` at the time of the call. On Docker Compose, run this in the deployment directory within 2 minutes of the call:

```bash
docker compose logs --since 2m mcp-proxy | grep "request completed"
```

A `relay authenticated` line from the `tunnel-client` log is weaker evidence. It shows only that Anthropic accepted the connect token, and it proves neither a current connection nor a correct domain and certificate. Research preview tunnels need release 3.0.0 or later for these checks.